**Q: I'm new to hospital data work and keep hearing about "registries." What are they, and why do hospitals send data to them?**

A clinical registry collects standardized data on patients who share a common diagnosis, procedure or condition. Anthropic's April 8, 2026 article on Carta Healthcare gives three reasons that hospitals submit to registries: to benchmark outcomes, to identify gaps in care and to drive quality improvement. The article adds a caution, which is that registries are only as valuable as the data that feeds them, and producing that data is harder than it looks. The work of producing it from patient records is called clinical data abstraction, and Carta Healthcare's Lighthouse platform uses Claude for that work.